Background recovery in an iOS Zoom meeting app depends on state that the app has persisted, and the amount saved should be the minimum that recovery needs. That guidance sits beside two others, keeping the SDK secret out of the app bundle and registering delegates before meeting transitions. All three are guardrails of the iOS Join/Start Pattern, a Meeting SDK example in the Zoom plugin of anthropics/knowledge-work-plugins.